Meta Ads Skills by PaidSync.ai includes seven skills, each named with the prefix `meta-`: `meta-account-audit`, `meta-audience-overlap`, `meta-budget-bid-review`, `meta-campaign-build`, `meta-creative-fatigue`, `meta-lead-ads` and `meta-pixel-capi-check`. All seven deal with Facebook and Instagram advertising, and they come in one Claude marketplace plugin together with the Paidsync connector, which connects to `mcp.paidsync.ai`.